CoCounsel Legal, the plugin that brings Westlaw Deep Research into Claude, is a research tool and is not meant for drafting legal documents, forms or templates. It is not meant for commands to execute tasks either, and its README offers "Send me an email about X case" as an example of such a command. General legal definitions that don't require current authority are also outside its intended use.